An infrastructure engineer, Amara, is tired of pasting a long-lived secret into every build job that talks to Claude. Her jobs already receive identity tokens from the platform they run on, and she would rather sign in with those. The jobs are written in TypeScript.

The feature to look at in the Anthropic TypeScript SDK is Workload Identity Federation. Version 0.93.0, released on 2026-05-04, added it to the client, together with interactive OAuth and auth profiles.

Amara's organization also splits its work across several workspaces, and each job belongs to one of them. Version 0.94.0, released a day later on 2026-05-05, allowed the client to target a workspace for the OIDC (OpenID Connect) federation token exchange. Because she needs federation and workspace targeting together, she should upgrade to 0.94.0 or later.